# Worked example: annotating two tools on a memory server

Consider a Model Context Protocol (MCP) server, specification version 2026-07-28, that stores notes by key. One tool sets a key's value, overwriting whatever was there, and another reads a value back. Each tool can carry `ToolAnnotations`, optional hints that describe it to clients.

The writing tool comes first:

```json
{
  "name": "set_memory",
  "inputSchema": {
    "type": "object",
    "properties": {
      "key": { "type": "string" },
      "value": { "type": "string" }
    },
    "required": ["key", "value"]
  },
  "annotations": {
    "title": "Save Note",
    "readOnlyHint": false,
    "destructiveHint": true,
    "idempotentHint": true,
    "openWorldHint": false
  }
}
```

Setting the same key to the same value twice leaves the store as the first call left it. That is the meaning of `idempotentHint: true`: repeating a call with identical arguments has no additional effect on the environment. It has to be written out, because the default is `false`.

`openWorldHint` also needs an explicit value. It defaults to `true`, meaning that the tool may interact with an "open world" of external entities, while `false` marks a closed domain of interaction. The specification uses this contrast itself: a web search tool's world is open, and a memory tool's is not.

This definition has no top-level `title`, so the display name is "Save Note". The order is `title`, then `annotations.title`, then `name`.

The reading tool needs less:

```json
"annotations": { "readOnlyHint": true, "openWorldHint": false }
```

`destructiveHint` and `idempotentHint` are omitted because they carry no meaning when `readOnlyHint` is `true`. All of these values remain unguaranteed hints, and a client that does not trust this server should never decide on tool use from them.